**Reading generated output from the beta Claude Messages API**

Generated output does not arrive as a single string. A response to `POST /v1/messages` delivers a list of blocks, and the value that tells a client which fields a block has is its `type`. Possible kinds include text, thinking, redacted thinking, `tool_use`, `server_tool_use` and `web_search_tool_result`. The list is the `content` field of the `BetaMessage` object, an array of `BetaContentBlock`. With a single text block it reads:

```json
[{"type": "text", "text": "Hi, I'm Claude."}]
```